**Isn't `medium` the default effort on every Claude model? Our benchmarks for Claude Fable 5.2 assumed so.**

No. `medium` is the default on Claude Opus 5.5, while Claude Fable 5.2 defaults to `high`. The `effort` parameter controls how deeply the model thinks, so a request that omits it runs one level higher on Claude Fable 5.2. Nothing fails, and the difference appears only in cost, latency, and results.

Set `effort` explicitly in your requests. Then repeat your effort sweep, comparing the levels on your own evals, and take fresh cost and latency baselines. As part of the same migration, review the system prompts, skills, and other instructions carried over from Claude Opus 5.5, since they were written for the earlier model.